# Streaming Versus Polling: Two Ways to Read Claude Managed Agents Events in Python

A session in Claude Managed Agents (beta) reports its activity as events. The Anthropic Python SDK can stream them or list them, and each approach has its own hazards.

## Streaming

Order matters. In a loop that serves custom tools (tools your client runs), open the stream first and send the `user.message` while it is live.

```python
with client.beta.sessions.events.stream(session.id) as stream:
    client.beta.sessions.events.send(
        session.id,
        events=[{"type": "user.message", "content": [{"type": "text", "text": "Run the tests."}]}],
    )
    for event in stream:
        ...  # match on event.type and event.evaluated_permission
```

A plain `match` loop of this kind has gaps. It does not recover from a dropped stream or a process restart. An error in a tool, or a send that fails, ends it. When an interrupt closes a call before the tool has begun, perhaps while a person is still deciding whether to approve, the loop runs the tool regardless.

## Polling

A poll is one call to `list`, followed by iteration over `data`. Every event exposes `type` and `id`.

```python
events = client.beta.sessions.events.list(session_id=session.id)
for event in events.data:
    print(f"{event.type}: {event.id}")
```

The hazard here is timing. Use the SDK in preference to raw `requests` or `httpx`. In those libraries, `timeout=(5, 60)` and `httpx.Timeout(120)` may look like limits on the whole call, but they are per-chunk read timeouts that restart with each byte received. A response that keeps dribbling data can hold the caller indefinitely.

A hand-rolled poll loop that needs a hard wall-clock cutoff has two options: compare `time.monotonic()` against a deadline in the loop and exit explicitly, or wrap the call with `asyncio.wait_for()`.